`onMixedAudioRawDataReceived` and `onOneWayAudioRawDataReceived` are the raw audio callbacks that the Zoom plugin's Linux example for the Zoom Video SDK labels optional. Both receive an `AudioRawData*`, and the one-way callback also receives an `IZoomVideoSDKUser*`. `BotDelegate.h` repeats these two names among its empty stubs. A third callback, `onShareAudioRawDataReceived`, exists in the header only as such a stub.

```cpp
// Audio raw data (optional)
virtual void onMixedAudioRawDataReceived(AudioRawData* data_) override;
virtual void onOneWayAudioRawDataReceived(AudioRawData* data_,
                                         IZoomVideoSDKUser* pUser) override;

virtual void onShareAudioRawDataReceived(AudioRawData*) override {}
```